MLflow Skills, a Claude marketplace plugin for working on AI agents with MLflow from Claude Code, provides 11 specialized skills. Its listing says that together they cover the full agent improvement loop. The coverage begins with adding tracing to code, continues through systematic evaluation, and extends to targeted issue fixing with regression tests. MLflow 3.8+ is required.